A two-sentence checkpoint prompt is enough to define where Claude Fable 5 stops during a long-running workflow. A checkpoint here is a point at which the model pauses for the user, and the prompt works without enumerating every case:

```text
Pause for the user only when the work genuinely requires them: a destructive or irreversible action, a real scope change, or input that only they can provide. If you hit one of these, ask and end the turn, rather than ending on a promise.
```